# Briefing: The html-plan Plugin

**What it is.** html-plan is a community plugin found in the GitHub repository anthropics/claude-plugins-community. It writes an implementation plan and delivers it as one HTML page. According to its README, the result is a plan you can read in a minute and answer in place.

**What it requires.** The only dependency is `node`. The plugin needs it for one stated purpose, which is packing the page into a single file. No other dependencies are required.

**Where to see a sample.** A complete plan is included with the plugin at `skills/html-plan/examples/scheduled-send.html`.

**About the repository.** anthropics/claude-plugins-community is a read-only mirror of the community plugin marketplace, and it holds community-contributed plugins for Claude Cowork and Claude Code. Its README says that every listed plugin has been submitted via claude.ai, has passed automated security scanning and has been approved for distribution.

**A warning on availability.** The repository's README marks the repository as deprecated and says that it will be archived and then deleted. It directs people to find plugins at claude.ai/plugins instead. It also warns that plugins installed from this marketplace may stop loading, and asks users to install them again from claude.ai/plugins.